**`output_behavior` in the Claude Dreams API**

`output_behavior` determines where a dream writes its result. A dream is an asynchronous Claude API job that reads a memory store and past sessions and writes a reorganized version of that store. By default, the result goes to a new memory store and the input memory store is not changed. Setting `output_behavior` to `update_existing` makes the dream write into the input memory store instead. The Dreams API is in research preview, so this shape may change without a deprecation period.